**Is there an Anthropic course for researchers, and how big a commitment is it?**

*I run a small lab and keep hearing that I should get better at using AI. Does Anthropic offer any training meant for scientists? I'd like to know the time involved before I start, and whether I get a credential at the end.*

Yes. Claude Academy has a course called AI Fluency for Scientists, which is in beta. It is a structured program that teaches scientists to approach their work in an AI-fluent way. The course has 40 lessons and takes about 3 hours in total. It does not award a completion badge, so finishing it will not give you that credential to display.